A developer adopting Claude Fable 5.2 (`claude-fable-5-2`), Anthropic's model for demanding reasoning and long-horizon agentic work, could also use it with a feature that was still labeled research preview. Support was reported in the Claude Platform release notes dated November 9, 2026, the day the model launched. The feature whose supported models came to include it was Dreams.